`claude_artifact_invite_created` in the Claude Compliance API (`GET /v1/compliance/activities`) records a member inviting, or re-inviting, an email address outside the organization to an artifact. `claude_artifact_invite_revoked` records a member withdrawing such an invitation, which removes any access it had granted. `claude_artifact_invite_role_updated` records a member changing the invitation's access level, whether it was pending or already accepted. In all three, the actor is the member who took the action.